Dispatchers at a moving company approve truck bookings that a Claude agent requests, sometimes an hour late. The developer needs a way to tell whether a request still stands by then. In Claude Managed Agents the booking is a custom tool call, which the company's application runs, and such a call can close before the application gets to it.

The session's events give two signs. One is that the call already has a result that your client didn't send. The other is that the call's thread has ended. If either holds, the call is closed, and the client skips it.

Apply the check at two moments: after an approval, before running the tool, and after reconnecting to a paused session, when working through the calls listed in `stop_reason.event_ids` on the latest `session.status_idle` event. The 200 returned for a `user.tool_confirmation` is no substitute, since closed calls return it too.